**Where does the iteration setting go in Go?**

Placement matters when building the beta tool runner of the Anthropic Go SDK. Settings of the Claude request itself, such as model `claude-opus-5-6` and 16000 max tokens, are nested in `BetaMessageNewParams`. The iteration setting, `MaxIterations`, sits beside that struct rather than in it. The whole value and the tool slice are passed to `client.Beta.Messages.NewToolRunner`. Below, `orderTool` is a tool from `toolrunner.NewBetaToolFromJSONSchema`.

```go
params := anthropic.BetaMessageNewParams{
    Model:     "claude-opus-5-6",
    MaxTokens: 16000,
    Messages: []anthropic.BetaMessageParam{
        anthropic.NewBetaUserMessage(anthropic.NewBetaTextBlock("Has order 1042 shipped?")),
    },
}
runner := client.Beta.Messages.NewToolRunner(
    []anthropic.BetaTool{orderTool},
    anthropic.BetaToolRunnerParams{BetaMessageNewParams: params, MaxIterations: 5},
)
```